Client assertions pass through two hands in Claude Platform OAuth (beta). First, your identity provider, a service in your own infrastructure, issues and signs the assertion, which is a short-lived JWT. Second, your back end sends it to `auth.claude.com` to authenticate your OAuth app. The app doesn't sign it. The back end places it in the request body with these parameters:

```
client_id=<your OAuth app's client ID>
client_assertion_type=urn:ietf:params:oauth:client-assertion-type:jwt-bearer
client_assertion=<JWT from your identity provider>
```

A confidential client can send `client_secret` in place of the last two.